"Direct sharing is turned off for your organization" is a message in the share dialog of a Claude plugin, seen on Team and Enterprise plans. It means that sharing between members is disabled, either for the whole organization or for your role. An Owner has to turn it on, so ask one to do that. In the meantime **Share** still opens and lets you remove people who have access, but adding anyone is blocked.